If three Claude Console workspaces should all have their data encrypted under a key from your own key management service, the key has to be attached to each of the three, since a customer-managed key (CMEK) is attached per workspace. The person who does this needs to be an Organization Admin. On Claude Models on Google Cloud (Anthropic managed), the role needed in its place is `roles/claude.admin`.